One sentence of an answer can span two content blocks when a Claude Messages API request uses the web search tool. The lead-in "Based on the search results, " may arrive as a `text` block with nothing attached, while "Claude Shannon was born on April 30, 1916, in Petoskey, Michigan" follows in its own `text` block with source references. A renderer should therefore expect some blocks to lack references, even though citing is always on for web search. The references are `web_search_result_location` objects, held in the block's `citations` array.